**Q: A colleague told me the catalyst list in Anthropic's earnings-preview skill is deliberately short, only three to five items. True?**

Your colleague has the count right. Step four of the earnings-preview skill in the `anthropics/financial-services` repository, the Catalyst Checklist, has Claude identify the 3-5 things that will determine the stock's reaction to an earnings report. Its template shows three kinds of item:

```
1. [Metric] vs. [consensus/whisper number] — why it matters
2. [Guidance item] — what the buy-side expects to hear
3. [Narrative shift] — any strategic changes, M&A, restructuring
```

Consensus is the published analyst estimate, while a whisper number comes from surveys of the buy-side, the firms that invest money. M&A stands for mergers and acquisitions.